**Q: What does the smallest working config for the Claude apps gateway look like, and can I commit it to Git?**

This minimal `gateway.yaml` runs the Claude apps gateway for Claude Code with an Amazon Bedrock upstream. Substitute your own `public_url`, `oidc` and `upstreams` values:

```yaml
listen:
  host: 0.0.0.0
  port: 8080
  public_url: https://claude-gateway.internal.example.com

oidc:
  issuer: https://login.example.com
  client_id: 0oa1example2
  client_secret: ${OIDC_CLIENT_SECRET}
  allowed_email_domains: [example.com]
  userinfo_fallback: true

session:
  jwt_secret: ${GATEWAY_JWT_SECRET}
  ttl_hours: 1

store:
  postgres_url: ${GATEWAY_POSTGRES_URL}

upstreams:
  - provider: bedrock
    region: us-east-1
    auth: {}

auto_include_builtin_models: true
```

Generate the `jwt_secret` value with `openssl rand -base64 32`. The `ttl_hours` setting is the session lifetime.

You can keep the file in version control. The gateway reads secrets through `${ENV_VAR}` expansion, so the client secret, JWT secret and Postgres URL come from environment variables and never appear in the file.